**The sealed ledger: an analogy for thinking-block signatures**

Picture a ledger in which a clerk periodically stamps a seal that vouches for every page written so far. Alter page 4, and every seal stamped after page 4 is void, while the pages themselves can still be extended at the end without harm.

Preserved thinking on the Claude API works much like this. It applies today to Claude Fable 5.2, Claude Mythos 5.2, Claude Fable 5.1, Claude Mythos 5.1, Opus 5.5+, Sonnet 5.5+ and Claude Haiku 5.5; the Prefix checks page keeps the model list and advises an append-only history. The seal is the `signature` on each `thinking` block.

**What the seal vouches for.** Three parts of the request: the top-level `system` prompt, the set of `tools`, and all messages that precede the block. When the client sends the transcript back, the API rebuilds that record from the request it received and requires it to match the signature.

**Who stamped it.** The signature also names the model that produced the block. Whether the model now serving the request can read that block at all is a different question, settled by a model check that runs separately from the conversation match.

**What one alteration costs.** Suppose a Claude Mythos 5.1 conversation has thinking blocks at turns 3, 5 and 7, and the client rewrites turn 4. The blocks at turns 5 and 7 both become stale from that single edit. Each later request that replays them fails the check afresh, so a tally of failed requests counts the same edit many times and makes the damage look larger than it is.